Tekton is a 3D reconstruction platform for historic buildings, and it won first place at Anthropic's Claude Opus 4.8 Build Day hackathon in June 2026. A user gives Tekton a historical building, and Claude researches it by pulling together schematics, construction documents, photographs and diagrams. Claude then assembles a 3D model of the structure across 339 incremental construction states.